# Anatomy of a JWT-SVID Presented to the Claude API

Four claims deserve attention when a SPIFFE workload authenticates to the Claude API through Workload Identity Federation (WIF). All four travel in a JWT-SVID, the token form of a SPIFFE identity. Structurally it is an ordinary signed JSON Web Token (JWT), and SPIRE, the SPIFFE reference implementation, issues it on demand through the Workload API. The other credential form, the X.509-SVID, plays no part here, because WIF accepts JWT-SVIDs only.

| Claim | Value | Where it comes from |
|---|---|---|
| `sub` | The workload's SPIFFE ID | Defined by the JWT-SVID spec |
| `aud` | `https://api.anthropic.com` | Supplied by the caller at fetch time |
| `iss` | The issuer | In SPIRE, the `jwt_issuer` server setting |
| `iat` | The issue time | In SPIRE, set automatically |

## Claims fixed by the standard

The SPIFFE ID in `sub` is a stable URI of the form `spiffe://<trust-domain>/<path>`, assigned to every workload. For `aud`, the SPIFFE Workload API obliges the caller to name an audience when it requests the token. Since both behaviors come from SPIFFE itself, `sub` and `aud` are the same across implementations.

The audience for the Claude API never varies. Enter `https://api.anthropic.com` in spiffe-helper's `jwt_audience`, in a Workload API `FetchJWTSVID` call, and in the `audience` matcher of the Anthropic federation rule.

## Claims that Anthropic adds

The JWT-SVID spec makes neither `iss` nor `iat` mandatory, yet Anthropic requires both. A token can therefore conform to the spec and still lack what Anthropic needs, so the SPIFFE implementation must be configured to populate the two claims.